**When the provider doesn't run the review**

Aisha administers Claude Desktop for a biotech lab. Her gateway forwards everything faithfully, but one model still returns no decisions on Claude's risky actions.

Two `no_verdict` reasons in the diagnostic report point at the provider. `server_unsupported` means it doesn't run the Auto mode review for this model or key, and `server_unavailable_disabled` means it has turned the review off. The remedy is the same for both: switch to a provider and model that run the review. As a stopgap, Aisha can turn off **Server-side Auto mode checks** by setting `inferenceGatewayAutoModeServerChecks` to `false`, so that Claude Code's built-in safety check reviews actions. That works only until the built-in check ends on February 16, 2027, at 10 AM Pacific Time (18:00 UTC).